**Q: My Managed Agents reference loop exits immediately without handling anything. On a follow-up turn I start the loop, then send the user's message. What's wrong?**

The order is reversed. Anthropic's TypeScript reference custom tool loop for Claude Managed Agents (`client.beta.sessions`) reads the session's history as it starts, and it ends at once if the last turn in that history is over. When you start it first, it sees the previous, finished turn and quits. Send the `user.message` event, then start the loop.

The mix-up is easy to make, because the simpler streaming loop for custom tools works the other way. There you open the stream before sending the `user.message`:

```typescript
const stream = await client.beta.sessions.events.stream(session.id);
```